**Runbook: closing a plugin pilot in a Claude Enterprise organization**

A pilot group was given early access to an organization-owned plugin through a group installation setting, the per-group value that controls who can use the plugin. The pilot is over, and the group should be treated like everyone else. These steps use the Plugins API, which is offered to Claude Enterprise organizations only (not Claude Console organizations, and not organizations with HIPAA readiness enabled).

1. **Confirm the credentials.** Use an Enterprise Admin API key with the `write:plugins` scope.
2. **Predict the result.** Once the group's setting is gone, its members fall back to the organization-wide value, or to the setting of another group they belong to. Check those values first.
3. **Remove the setting.** The request is `DELETE /v1/organizations/plugins/{plugin_id}/installation_settings/{target}`, where `{target}` is a group's `rbac_group_` ID or the literal `organization`. A pilot cleanup uses the group ID. The Python SDK takes the target as the positional argument and `plugin_id` as a keyword:

```python
client = anthropic.Anthropic()

removed_setting = client.organization.plugins.installation_settings.remove(
    "rbac_group_01F3xQqQzXyWvUtSrQpOnMlK",
    plugin_id="plugin_01Hq3vX8kZcN2mB7pR4tY9wL",
)

print(f"plugin_id: {removed_setting.plugin_id}")
```

4. **Log the confirmation.** The response has no `id`. It names what was removed by its composite key, `plugin_id` plus `target`:

```json
{
  "type": "plugin_installation_setting_deleted",
  "plugin_id": "plugin_01Hq3vX8kZcN2mB7pR4tY9wL",
  "target": { "type": "rbac_group", "rbac_group_id": "rbac_group_01F3xQqQzXyWvUtSrQpOnMlK" }
}
```

   For the `organization` target, `target` reads `{"type": "organization"}` instead.

5. **Verify in the right place.** The plugin's `updated_at` stays where it was, so an unchanged timestamp does not mean the call failed. The removal is recorded on the Activity Feed.